With an `env_...` ID in hand, a developer can fetch that single Claude Managed Agents environment (beta), the object that sessions name when they are created. Without a particular ID, the environments can be listed instead. The Anthropic Go SDK covers the single lookup with `client.Beta.Environments.Get` and the listing with `client.Beta.Environments.List`; both accept an empty params struct and return an error to check.

```go
// One environment, by ID
one, err := client.Beta.Environments.Get(ctx, environment.ID, anthropic.BetaEnvironmentGetParams{})
if err != nil {
    panic(err)
}

// The list of environments
all, err := client.Beta.Environments.List(ctx, anthropic.BetaEnvironmentListParams{})
if err != nil {
    panic(err)
}
```